Marta looks after her company's AI spending. Every month she pulls one large total through a small C# tool and then splits it by hand in a spreadsheet, guessing which team's work in claude.ai caused which share.

The usage and cost reports can do that split, and her tool reaches the options by moving to version 13.20.0 or later of the Anthropic C# SDK. Released on 2026-12-10, version 13.20.0 added filtering and grouping by claude.ai Project to both reports. It added the same two operations for Project tags, which are the tags on Projects, and it added support for Project tags in the Admin API. Marta can group the cost report by Project for a full breakdown, filter it to a single Project when one manager asks, or group by Project tag.